**Our retail shopping assistant shows matching products when a shopper describes what they want. The design team wants to add Claude's free-form replies next to the results. Does that affect whether it's promptable?**

Yes, that addition can flip the classification. Claude Platform treats an offering built on Claude as promptable or non-promptable depending on what end customers can do and get back.

As it stands, shoppers describe what they want in their own words and receive matching listings from your catalog. That is non-promptable, because the output is limited. If the assistant returns Claude's unrestricted replies alongside the catalog listings, it is promptable. The listings being present doesn't preserve the non-promptable classification once unrestricted replies appear with them, so review what shoppers would receive before you ship the new design.